**Q: What does the dataviz skill bundled with Claude Code do when I ask for a pie chart?**

Claude Code 2.1.314 updated the bundled dataviz skill to answer donut and pie chart requests with a different form: ranked bars, or a segmented bar that prints its values. The same release updated the skill's advice on axis tick labels. It advises printing y-axis tick labels in full under 10,000. For horizontal ones, it advises printing them in full under a million where they fit. The two thresholds differ, with 10,000 for the y-axis and a million for horizontal labels, and the horizontal case carries the condition about fitting.